Picking the text out of a Claude response means checking each content block, and the check is not portable between Anthropic SDKs. Java code looping over `message.content()` asks each block for its text variant and acts only when one is present. PHP code looping over `$message->content` and Ruby code looping over `message.content` test the block's class instead. The three expressions are these:

```java
block.text().ifPresent(textBlock -> IO.println(textBlock.text()));
```

```php
$block instanceof TextBlock
```

```ruby
block.is_a?(Anthropic::Models::TextBlock)
```